The witness-specific chronology is one of the variants that the chronology skill produces on request. The skill belongs to the litigation-legal plugin in Anthropic's claude-for-legal GitHub repository. This variant filters a matter's timeline down to events in which a named witness is the sender, a recipient, an attendee or the subject. It feeds witness preparation and helps reconstruct what that witness knew and when.